How much work is waiting in a self-hosted environment? Claude Managed Agents (beta) answers that with one read request that reports the work queue's depth, pending and workers information for a given environment ID. The API key goes in the `x-api-key` header. This operation is named WorkQueueStats, its path is `GET /v1/environments/{environment_id}/work/stats`, and the Python and TypeScript SDKs expose it as `client.beta.environments.work.stats`. It concerns self-hosted environments specifically.